**More tool use than you wanted on Claude 4.6**

A research assistant's system prompt, written for an earlier Claude generation, tells the model to use its tools aggressively and be very thorough. Moved to a Claude 4.6 model, the same wording might overtrigger, because Claude 4.6 models already act more proactively. The fix is in the prompt: tone down the lines that push for extra thoroughness and heavier tool use. Such lines are called anti-laziness prompting, and cutting them back is a standard part of migrating from earlier Claude models.